Data on Claude usage can land in the dashboards and alerting workflows that an organization already uses for everything else. According to Anthropic, getting that coverage means connecting the organization's Claude instance and configuring it. The condition is that the organization already uses one of the security and compliance platforms that have a Claude Compliance API integration.